# Rules and exceptions: removing and clearing things with the Claude Tag API

A tool that takes things away through the Claude Tag API (beta, Claude Enterprise organizations only) may run for organizations with different configurations. These rules are the ones that vary.

**Rule: turn Claude off before removing a Slack channel.** If the channel's own setting or an inherited one turns Claude on, the removal returns `400` with `slack_channel_enabled`:

```text
id: Claude is on in this channel; set `enabled` to false on the channel and then remove it
```

*Exception:* an organization under a restricted compliance configuration, such as zero data retention, can remove the channel while Claude is on in it.

**Rule: the HTTP method decides, not the intent.** Under that restricted configuration, every `POST` fails with `403` and `compliance_configuration_restricted`. A `POST` that only clears a value is refused too, while `DELETE` requests are still accepted.

*Caution:* the code alone doesn't identify the cause. An organization with a customer-managed encryption key can receive the same code, and in that case the API can refuse some requests, which differs from a block on every `POST`. Whichever cause applies, ask the Anthropic account team what the organization can change.

**Rule: deleting a credential depends on access to the credential endpoints.** Credentials belong to a Claude Tag Bundle, alongside its repositories, plugins and domain entries. An organization that can't use those endpoints gets `403` with `claude_tag_credentials_not_enabled` when it tries to delete one.

*Alternative:* an organization owner can delete the credential in claude.ai, so the tool should tell its user to ask one.